Over each weekend, a stock-photography agency has the Claude API turn contributors' rough notes into polished captions and keyword lists. Editors look at the results on Monday. An engineer notices that individual calls feel sluggish and wonders how to speed them up.

No person sits waiting on any of those responses, and that changes which tool fits. `/claude-api latency-optimize` exists to give users a shorter wait, cutting the time per completed task. When it finds traffic that nobody waits on, it says so and points elsewhere: to the `/claude-api cost-optimize` subcommand and to Batch Processing. The engineer's better move for the weekend caption job is to run `/claude-api cost-optimize` and look at Batch Processing. A feature where an editor watches a caption appear would be a different workload, one for which `/claude-api latency-optimize` is the fit.